**The `fallback-credit-2026-07-01` beta header**

`fallback-credit-2026-07-01` is the beta header that enables fallback credit on Claude Platform. Fallback credit lets a request that one Claude model refused be retried on a fallback model with a token that credits what the first model read from its cache. The feature has beta status everywhere it runs: the Claude API, Amazon Bedrock (bedrock-runtime included), Claude Platform on AWS, Claude Models on Google Cloud in both its Anthropic managed and Google managed forms, and Microsoft Foundry.